**Removing a Skill and every version in one call**

A cleanup script that deletes a Skill through the beta namespace takes all of that Skill's versions with it in Go SDK 1.68.0, Java SDK 2.59.0, Python SDK 1.2.0, Ruby SDK 1.67.0, C# SDK 12.44.0, and TypeScript SDK 0.122.0, which shipped on August 27, 2026. The method with this behavior is `client.beta.skills.delete()`. Code upgrading to these versions also needs a type name updated: the container Skill reference in beta Messages, formerly `BetaSkill`, became `BetaContainerSkill`.